"Can I retire the old version of our bot without losing its nightly run?" asks a developer at a community radio station, whose assistant compiles the next day's playlist notes on a schedule.

He manages Claude Managed Agents with the Anthropic Terraform provider, so the order of steps matters. Running `terraform destroy` on an `anthropic_beta_agent` archives the agent permanently, and the agent's deployments are archived along with it. To keep the nightly run, he must move the deployment to a new agent first and destroy the old agent afterward.

If the station later drops the nightly job, destroying the `anthropic_beta_deployment` archives that deployment permanently and ends its schedule. Both types call beta APIs. Some provider resources have deletion protection, which is on by default. While it's on, `terraform destroy` stops with an error instead of archiving anything that it protects.